Sorting customers into two lists is the job facing a property-maintenance ticketing startup: a workspace was archived before the move away from it had finished, the renewal job has been halted, and now everyone's access has to be restored.

The product uses Linked billing, in beta on the Claude API, where requests with a customer's own access token run in the app's default workspace. An archive can't be undone, so recovery starts by choosing a new default workspace on the app's **Client authentication** tab in the Claude Console. Then:

* **Customers who had a refresh token:** Link each one again, following the "Link a customer again" procedure. Don't refresh them, because a refresh now ends the connection.
* **Customers without one:** They stay linked. Have each approve again, meaning the same approval as at first linking, with the existing user profile and no unlinking.